**Rewriting the system prompt mid-conversation**

A language tutoring app rewrites its system prompt on every turn to include the student's current score, then resends the whole chat, including the model's earlier thinking blocks. The approach went unnoticed on Claude Sonnet 5.5. On Claude Sonnet 5.6, follow-up turns fail with a 400 error saying "bound to a different conversation".

A thinking block holds the model's reasoning from an earlier response. When one is sent back, the Claude API checks that the system prompt, tools and messages before it haven't changed. On Claude Sonnet 5.6, a Messages API request that fails this check returns the 400 error by default. The same request might succeed on Claude Sonnet 5.5.

The developer stops altering the system prompt within a conversation and leaves everything before each thinking block as it was. Before switching other features, he checks whether they edit earlier turns as well.